**We've got old systems nobody can rebuild, and migrating them always looked too costly. What now?**

For legacy systems that can't be rebuilt, Anthropic's Michael Moore gives three instructions in "Seven security projects for defenders to start now" (December 2026): isolate them, monitor them closely, and put a date on their replacement. He also suggests revisiting the cost question. Migrations that were once too expensive to justify are worth considering again, he says, because AI models are increasingly efficient at reading old code, documenting it, writing the tests it lacks, and ensuring that a migration or rewrite passes those tests.